**Q: I spotted a WorkOS connector in the Claude marketplace. Is it a third-party wrapper someone built, or does it come from WorkOS itself?**

It is WorkOS's official connector. The Claude marketplace lists it as a way to manage your WorkOS workspace from Claude in plain language, so you describe what you want in ordinary sentences, such as asking Claude to look up an organization or check a single sign-on (SSO) connection. The connector is backed by the same API that powers the WorkOS Dashboard. WorkOS itself is an enterprise-identity platform, and the listing says the connector brings that control surface into Claude.